**A mix of old and new servers**

Andre runs developer tooling at a retailer. Some of the company's Model Context Protocol (MCP) servers were upgraded recently and others haven't changed in a year. He worries he must label each one by hand before rolling out Claude Code v2.1.323 or later, which connects only through the v2 MCP client runtime.

Claude Code works this out with the servers. On the v2 runtime outside compatibility mode (the mode started with `MCP_SDK_GENERATION=v1`), it asks HTTP, stdio, and claude.ai connector servers whether they support protocol revision 2026-07-28 and uses that revision with those that do. Other servers connect with the handshake from before that revision.

One exception can surprise Andre: Anthropic can keep a specific server on the earlier handshake, or off its notification stream, with a feature flag that Claude Code fetches.